**Four ways a Zoom media stream bot can fail**

A developer debugging a bot that reads Zoom Real-Time Media Streams (RTMS) may face a webhook that never shows up, a signaling handshake that fails, a connection dropped by a keep-alive timeout, or repeated reconnections. These four problems have headings of their own: "Webhook Never Arrives", "Signaling Handshake Fails", "Keep-Alive Timeout" and "Frequent Reconnections". They make up the Troubleshooting part of the RTMS Bot example in the partner-built Zoom plugin, found at `partner-built/zoom-plugin/skills/rtms/examples/rtms-bot.md` in the anthropics/knowledge-work-plugins repository on GitHub.